A dependency tree may resolve `zod` to version 4 while a library in it needs the version 3 API. Importing `zod/v3`, an entry point available since zod 3.25, keeps the v3 API in that situation. Anthropic Sandbox Runtime (srt) takes this approach, and its dependency range for `zod` is `^3.25.0`.